**Changing, clearing and viewing plugin installation settings from Rust**

On the path `/v1/organizations/plugins/{plugin_id}/installation_settings/{target}`, a `POST` updates an organization plugin's installation setting and returns `PluginInstallationSetting`, while a `DELETE` removes it and returns `DeletedPluginInstallationSetting`. Viewing the settings is `GET /v1/organizations/plugins/{plugin_id}/installation_settings`, answered with `Page<PluginInstallationSetting>`. Rust developers using Anthropic's SDK reach these through `client.organization().plugins().installation_settings()`, calling `update(InstallationSettingUpdateParams)`, `remove(InstallationSettingRemoveParams)` or `list(InstallationSettingListParams)`. The deleting method here is named `remove`, not `delete`.

```rust
// params: InstallationSettingRemoveParams
client.organization().plugins().installation_settings().remove(params).await
```